# Maintenance checklist: auditing old Claude Code configuration

Configuration written for earlier Claude Code versions can hold keys that no longer matter or that sit in the wrong file. Work through this list when cleaning up.

- [ ] **Search `~/.claude.json` for `permissionExplainerEnabled`.** This file is Claude Code's global config. The key was removed in v2.1.257, along with the `Ctrl+E` command explanation that shell permission prompts offered.

- [ ] **Search your settings files for `keybindingFlavor`.** The key is deprecated and has no effect, since the word-editing shortcuts follow readline conventions in all cases. You can drop the line.

- [ ] **Review the version floor.** `minimumVersion` prevents auto-updates from installing a version lower than the one you name. It is valid in the user file `~/.claude/settings.json`, the project file `.claude/settings.json`, the local file `.claude/settings.local.json`, and organization-deployed managed settings, so look in all four.

- [ ] **Confirm that the telemetry command still exists.** `otelHeadersHelper` points at a command of your own that produces rotating OpenTelemetry headers. Like `minimumVersion`, it can appear in any of the four files.

- [ ] **Locate `pluginConfigs`.** The answers you gave to a plugin's configuration dialog are stored under this key. User settings and managed settings are the two places it can go, so a copy in a project or local file is misplaced.

- [ ] **Leave `pluginSuggestionMarketplaces` to administrators.** It selects which marketplaces can surface install suggestions inside `/plugin`, and only managed settings can hold it. Remove it from any developer-owned file and send the request to whoever deploys managed settings.